**A day set aside for work that isn't needed**

The project plan at a sports ticketing company reserves a full day for rebuilding container images. The team is installing an MCP tunnel for Claude Enterprise behind the company's HTTP forward proxy and expects certificate work. Then the network engineer mentions that the proxy never decrypts HTTPS traffic.

That answer removes the day from the plan. When the forward proxy doesn't intercept TLS, three tasks remain:

1. Set the forward proxy's address. The setup component and the tunnel client read it from `HTTPS_PROXY`, in a form such as `http://proxy.example.corp:3128`.
2. Configure the forward proxy.
3. Continue the deployment.

Choosing which tunnel tokens the proxy can read, and adding the proxy's certificate authority (CA) to the images, belong to the case where the proxy does intercept TLS. The ticketing team skips both.